The label "library defaults, not plant data" on quoted hours signals that the hours were worked out from a drawing using library defaults and are ranked as first-principles. Where a setup time or tool-change figure had to be assumed, each variance that depends on it names the assumption. A plant sees this when its machining data has not been configured in the Claude for Manufacturing plugin; the two skills that apply the fallback are `quote-build` and `rfq-to-quote`.